An engineer at a logistics startup builds an MCP client that describes itself in a JSON file hosted on the company's domain. The template he copied tells servers that the client does not authenticate when it requests tokens. His team already has a key pair, and he asks whether the client can use it or is stuck with that setting.

He has a choice. The hosted file is an OAuth Client ID Metadata Document, and Model Context Protocol proposal SEP-991 (created 2025-07-07) lists "none" as the `token_endpoint_auth_method` for public clients. It also notes that a client can use `private_key_jwt` instead, because the client metadata can provide public key information.

```json
"token_endpoint_auth_method": "private_key_jwt"
```

SEP-991 is Final and kept as a historical record. The current MCP specification and its changelog hold the authoritative requirements he should follow when wiring this up.